On Monday, a product manager finds that Claude can no longer open her OneNote meeting notes, though nobody labeled them. Her file searches now come back without the snippets of text they used to show. Over the weekend, IT had added a list of blocked Microsoft Purview sensitivity labels to Claude Desktop's local Microsoft 365 connector.

Both changes follow from that list. As soon as a label list is set, the connector blocks more than the content that carries the listed labels. All OneNote, Loop, and Whiteboard items are blocked. So is any item the connector checks but whose label it can't read, a password-encrypted file for example. Results from a file search or a whole-mailbox search also stop including text excerpts.

An administrator planning a label list can warn users about these effects beforehand.